To record the right list version when marking a customer for Enterprise Frontier Safeguards (EFS) in the Claude Console, an Organization Admin compares the version used for the match with the newest one, which is preselected. If the match used an older version, the admin picks it under **Eligibility list version**. The mark is made either by following **Add user profile** or by switching on **EFS eligible** in an existing profile. Both start from the User profiles page at platform.claude.com/user-profiles.